**`backend` and its matching nested key**

`backend`, inside `server.config.files.store`, selects the cloud storage service for the Files API (preview) of self-hosted Claude Managed Agents on Kubernetes. A sibling key with the same name as the `backend` value carries the fields for that service:

```yaml
# Amazon S3
store: {backend: s3, s3: {bucket: <bucket>, region: <region>}}
# Google Cloud Storage
store: {backend: gcs, gcs: {bucket: <bucket>}}
# Azure Blob Storage
store: {backend: azure, azure: {account: acmecmafiles, container: files}}
```

Use only the form that matches your cloud.